Work with Notion databases, data sources and views from Claude is covered by six named tools. For databases there is `notion-create-database`. Data sources have `notion-query-data-sources`, `notion-query-multiple-data-sources` and `notion-update-data-source`, while views have `notion-create-view` and `notion-update-view`. Meeting notes get a separate tool, `notion-query-meeting-notes`. Each of these appears in the tool list of the Notion connector in the Claude marketplace.